**Fallback configuration for Claude Fable 5 is per request**

The fallback configuration tells a Claude Fable 5 API call to retry on Opus 4.8 when a safety classifier blocks it. It applies only to the call that carries it. Anthropic provides no account-level switch and no session-level switch that turns the Opus 4.8 fallback on, so each API call must include the configuration. When a blocked call has not enabled fallbacks, the response is a refusal; nothing silently retries it on the fallback model.